**`client.beta.organization.rateLimits.list` (Anthropic TypeScript SDK, beta)**

`client.beta.organization.rateLimits.list({ ...params })` lists the rate limits of the organization as a whole. The beta method belongs to the Anthropic TypeScript SDK, sends GET `/v1/organizations/rate_limits` and returns `BetaOrganizationRateLimitsPageCursor`. It is the only method on `client.beta.organization.rateLimits`. The similarly named workspace-level resource, `client.beta.organization.workspaces.rateLimits`, differs in having an `update` method in addition to its `list`.

```ts
// GET /v1/organizations/rate_limits
client.beta.organization.rateLimits.list({ ...params })
```